`ZoomMtg` is the global singleton through which Client View, the full-page mode of the Zoom Meeting SDK for Web, is controlled. Its API is callback-based: a call takes `success` and `error` functions that run when the operation finishes. Events in Client View are handled with `inMeetingServiceListener()`. The callback style looks like this:

```javascript
ZoomMtg.init({
  leaveUrl: '/meeting-ended',
  success: () => console.log('SDK initialized'),
  error: (err) => console.error('Init failed:', err)
});
```